The "Tool use" section of Claude with Amazon Bedrock, a course on Claude Academy, starts with Introducing tool use and continues through these lessons: Tool functions, JSON Schema for tools, Handling tool use responses, Running tool functions, Sending tool results, Multi-Turn conversations with tools, Adding multiple tools, Batch tool use, Structured data with tools, Flexible tool extraction and The text editor tool. A quiz on tool use closes it.